**Does a long-running pod need its own refresh logic for the Claude API?**

A worker whose projected token has `expirationSeconds: 600` can run far longer than ten minutes, and Kubernetes writes a fresh JWT to the mount path before that period elapses. Under Workload Identity Federation (WIF), the application does not have to track the rotation. Every exchange for an Anthropic access token begins with a new read of the file, and the access token is renewed automatically. The component doing this work is the Anthropic SDK, once the pod sets `ANTHROPIC_IDENTITY_TOKEN_FILE` and the variables for the federation rule, organization, service account and workspace IDs.